Jonas administers developer machines at a publisher. Repositories keep arriving with their own tool servers configured, and he wants Claude Code to ignore those along with the ones people add privately.

He locks the `"mcp"` surface with the managed-only setting `strictPluginOnlyCustomization`:

```json
{
  "strictPluginOnlyCustomization": ["mcp"]
}
```

Claude Code stops loading MCP servers from `~/.claude.json` and `.mcp.json`. The lock is not a total ban, because four groups still load: servers from `managedMcpServers`, claude.ai connectors, servers passed with `--mcp-config`, and servers from plugins. Skills-directory plugins, the plugin folders under `~/.claude/skills/` or `.claude/skills/`, are excluded from that last group. One more file changes the picture: if Jonas also deploys `managed-mcp.json`, its exclusive control decides which servers load.